A developer at a recruiting firm is writing the code that carries out Claude's clicks and keystrokes on job boards. Long sessions pile up screen captures, some clicks land before a page is ready, and failed runs leave no trail. She wonders whether she has to invent practices for all of this herself.

Anthropic already has guidance that fits. Her code is a browser executor: the part of an application that runs the calls Claude makes through the browser use tool (`browser_toolset_20260801`). The advice published for the computer use tool applies to browser executors as well. It covers three topics: "Optimize model performance with prompting," "Manage screenshot history," and "Follow implementation best practices." The last one addresses action delays, action validation, and logging. Her symptoms map onto it directly: screenshot history for the pile of captures, action delays for early clicks, and logging for unexplained failures.